Binder-gauntlet, the de novo miniprotein binder design skill in Anthropic's life-sciences repository, restricts what its dossier says about pharmacokinetics (PK). The honest-limits wording is: "Pharmacokinetics is determined mainly by size and format at this scale, not by sequence; no PK is predicted here beyond the format note." The scale in question is that of miniproteins, and the sentence is one of the developability caveats in `references/honest-limits.md`.